Code that parses a response from `GET /v1/organizations/analytics/artifacts` reads two top-level keys: an array called `data` and a string-or-null cursor called `next_page`. An example row carries the counts `artifacts_created_count`, `published_artifacts_created_count` and `distinct_user_count`, together with `artifact_type`, `is_shared`, `product`, `rbac_group_id`, `rbac_group_name` and `user_id`. In the Claude API's beta Get Artifact Activity endpoint, each such row is a `BetaAnalyticsArtifactActivity`.